**Before you upgrade: image preparation for a Claude Enterprise MCP tunnel stack on Docker Compose**

Two kinds of install of the MCP tunnel stack have image work to finish before an upgrade starts: installs that pull from a private registry, and installs whose images were built for a forward proxy. A forward proxy here is the proxy that outbound traffic passes through, which is separate from the stack's own `mcp-proxy` service. An install can be both kinds at once.

*If you pull from your own registry*

1. Verify the new release at its public addresses before anything is copied.
2. Copy the release into your registry by digest. The copying tool has to keep the digest; `crane copy` is one that does.
3. Point Compose at the copies. The variables `PROXY_IMAGE` and `TUNNEL_CLIENT_IMAGE` in `.env` select the images.

The copy is recurring work: the new images have to be copied ahead of every upgrade.

*If you built images that carry a forward proxy's CA*

1. Repeat the five steps that add the forward proxy's CA to the images, and only those five, this time building on the new release.
2. Pin the digests of the new builds, which is part of those five steps.

The rebuild matters because an upgrade keeps whatever digests you pinned. An operator who skips it still has the digests of images built on the previous release in place after the upgrade.

*If neither applies*

An install that pulls from the public addresses and has no custom-built images needs neither set of steps.